**Picking the event for a workspace or channel question**

Each question about a Slack workspace or channel in Claude Tag maps to one Activity Feed event. Was it removed? Look for `ccr_agent_deleted`. Did someone change a setting? That is `ccr_agent_updated`. Was it set up and tied to its Slack IDs? See `ccr_agent_slack_binding_created`. For setup itself, the event is `ccr_agent_created`. These apply to edits in claude.ai and to calls to the beta Claude Tag API, which only Claude Enterprise organizations can use.